**I'm building a status panel for Claude Managed Agents sessions. Which event do I watch to label a turn "refused"?**

Watch the idle event. In Managed Agents, a refusal (a request declined by a safety classifier) ends the agent's turn and the session goes idle, so that event carries the signal.

Inspect two fields on it: `stop_reason` and `stop_details`. If either one has the type `refusal`, mark the turn as refused. The rule is an "or", so a panel that reads only one of the fields isn't applying the full check. Going idle alone isn't the test either, since the label depends on finding the type `refusal` in one of those two places.